BotFather is where you create the bot for the Claude Code Telegram channel, a research preview plugin that pushes Telegram messages into a running Claude Code session. Open BotFather in Telegram (https://t.me/BotFather) and send this command:

```
/newbot
```

Give the bot a display name and a unique username that ends in `bot`. BotFather returns a token, which you copy for configuring the plugin later.